**Q: My Claude Code background session says bypass permissions was "requested at launch and ignored." It really was me who asked for it. Why didn't it take?**

You're seeing this notice:

```text
Bypass permissions was requested at launch and ignored · if that was you, ~/.claude/settings.json needs "skipDangerousModePermissionPrompt": true
```

`bypassPermissions` mode comes with a warning dialog in which you accept responsibility for actions taken without permission checks. A background session looks for that acceptance in user or managed settings. This one found none there, so it ignored the bypass request you made at launch.

Add the key to `~/.claude/settings.json`:

```json
{
  "skipDangerousModePermissionPrompt": true
}
```

Then start a new background session. Keep this mode to isolated containers or VMs, because most tool calls run unreviewed in it.